A reply from Claude may consist of a sentence of text followed by a tool call, and an interface might render each in its own panel. To open and close those panels at the right moments, the handler needs the edges of every content block, a block being one unit of the reply. Claude Messages API streams, as read with the TypeScript SDK, mark the beginning of a new text or tool_use block with `content_block_start` and mark a finished block with `content_block_stop`.